**About a third of would-be tickets get resolved through our self-service options and never hit the Claude router. I assumed that meant the router was underused. Is it bad?**

It's a good sign. That share is your self-service deflection rate: the percentage of potential tickets resolved through self-service options before they enter the routing system. A higher rate indicates that triage ahead of routing is working well. The target is 20–30 percent, so roughly a third puts you slightly above it, while top performers reach 40 percent or higher. Deflection rate is one of the general support criteria that are useful whether or not an LLM does the routing, so it can sit on the same scorecard as your Claude routing metrics.